**Collecting ranked rows into days (Python)**

A table with one line per day, as the legacy Usage and Cost API produced, has to be assembled client-side from the rows of Claude's beta Usage and Cost Analytics API. Collect rows under their `starting_at`, then treat missing older days as zero; a missing recent day may only mean its data hasn't landed. The query parameters `order_by=time&order=asc`, not used below, deliver days chronologically. The Python SDK method is `client.beta.organization.analytics.usage.list`.

```python
import anthropic

client = anthropic.Anthropic()

rows = client.beta.organization.analytics.usage.list(
    starting_at="2026-09-01T00:00:00Z",
    ending_at="2026-09-08T00:00:00Z",
    time_bucket_width="1d",
    group_by=["model"],
    limit=1000,
)

days = {}
for row in rows:
    days.setdefault(row.starting_at, {})[row.group.model] = row.usage.total_tokens
```